**Finding the ID of an empty plugin marketplace**

Uploading a plugin into a particular marketplace, or showing only that marketplace's plugins, requires its ID, and you may need it while the marketplace is still empty. In a Claude Enterprise organization the ID comes from listing marketplaces, which does not depend on their having plugins yet. If the library marketplace is missing from the results, nothing has been created in it so far; it shows up after a first creation made in claude.ai or by the API. The Plugins API call for this lookup is `GET /v1/organizations/plugin_marketplaces`.